`@ts-expect-error` is the TypeScript comment for sending a request parameter that the Anthropic TypeScript SDK's types don't list. It is enough because the SDK performs no runtime check that a request matches its type.

```typescript
client.messages.create({
  // ...
  // @ts-expect-error baz is not yet public
  baz: "undocumented option"
});
```

The extra parameter usually lands in the query of a `GET` request or the body of a `POST` request. It is silently dropped on `DELETE` requests and on calls with no query or body parameters of their own.